A beekeeping co-op's developer rebuilds his hive-records host from a different base image now and then, and he dislikes certificates that depend on whatever defaults the system ships. The manual install of MCP tunnels on Claude Platform (research preview) spells out every extension.

For the certificate authority (CA), `-addext` flags make it meet the certificate requirements whatever the distro's `openssl.cnf` says:

```bash
openssl req -x509 -newkey rsa:2048 -nodes \
  -keyout data/ca.key -out data/ca.crt \
  -days 3650 -subj "/CN=mcp-tunnel-ca" \
  -addext "basicConstraints=critical,CA:TRUE" \
  -addext "keyUsage=critical,keyCertSign,cRLSign" \
  -addext "subjectKeyIdentifier=hash"
```

The server certificate takes its three extensions from a file, which is later passed to the signing command as `-extfile data/tls.ext`:

```bash
cat > data/tls.ext <<EOF
subjectAltName = DNS:${TUNNEL_DOMAIN},DNS:*.${TUNNEL_DOMAIN}
authorityKeyIdentifier = keyid,issuer
extendedKeyUsage = serverAuth
EOF
```

`TUNNEL_DOMAIN` is the **Domain** copied from the tunnel detail page in the Claude Console.